`wait_answer` is the variable in Anthropic's Python loop for async tools on the Claude Messages API that holds the text sent back for each `wait` call, in a plain `tool_result` with no `status`. It takes one of three values, depending on whether late results (final results of slow calls) arrived or calls remain running. In the `user` message, results for the response's own calls, `wait` included, come first, and the late results follow.

```python
if late_results:
    wait_answer = "A result arrived."
elif running:
    wait_answer = f"No news. The wait ended after {held_seconds} seconds."
else:
    wait_answer = "No call is running."
```